On-call staff at a charity's donor-research service get paged whenever a helper shows `terminated` while the larger job is still going. In Claude Managed Agents (beta), that status is part of ordinary cleanup.

The job is a workflow run, an execution of an agent-written program whose agents each work in a session thread. The server archives each thread no later than the end of its run. It can archive one sooner, once the thread returns its result or the run finishes with it. If the thread is still running or waiting on your client at that point, the server stops it first. An archived thread stays in the thread list with status `terminated`.

You don't need to archive a run's threads yourself. The developer removes the page and reads each thread's events to find failed work.